"Did my stop request go through?" asks a developer at a museum that generates audio-guide scripts with Claude in bulk. Her Go tool calls off a run but throws away what the call returns, then makes a separate lookup to see what happened.

She can read the answer from the call itself. In the Claude Go SDK, `client.Messages.Batches.Cancel`, part of the Message Batches API for asynchronous requests, returns two values: the batch and an error. Once the error has been checked, the batch's `ProcessingStatus` field reads `"canceling"`.

```go
canceled, err := client.Messages.Batches.Cancel(ctx, batch.ID, anthropic.MessageBatchCancelParams{})
if err != nil {
    log.Fatal(err)
}
fmt.Println(canceled.ProcessingStatus) // "canceling"
```

A tool that logs the outcome should expect that exact string. It is a different value from `anthropic.MessageBatchProcessingStatusEnded`, the status that a polling loop waits for before retrieving results.